**Q: Mocks are fine, but I want the Python Claude Agent SDK's S3 `SessionStore` example tested against real object storage. How, and will it leave junk in my bucket?**

A live end-to-end suite covers this reference adapter, which stores session transcripts in S3. It works with a real S3-compatible backend and stays skipped until the four `SESSION_STORE_S3_*` environment variables are set. A local MinIO container is a quick option:

```bash
docker run -d -p 9000:9000 minio/minio server /data
# create the bucket once:
docker run --rm --network host minio/mc \
    sh -c 'mc alias set local http://localhost:9000 minioadmin minioadmin && mc mb local/test'

SESSION_STORE_S3_ENDPOINT=http://localhost:9000 \
SESSION_STORE_S3_BUCKET=test \
SESSION_STORE_S3_ACCESS_KEY=minioadmin \
SESSION_STORE_S3_SECRET_KEY=minioadmin \
    pytest tests/test_example_s3_session_store_live.py -v
```

Every run picks a random key prefix and deletes everything beneath it on teardown.